Before a database migration, Roberto wants to read Claude's proposed steps and leave remarks on them. His habit has been to copy the steps into a text editor, annotate them, and paste everything back into Claude Code.

The built-in mod `cc-plugin-plan` handles this. A mod is a plugin whose event handlers run inside Claude Code, and this one takes over `/plan` and shows Claude's plan in a sidebar where he can comment on it. It is on in some terminal sessions in fullscreen mode, so it won't be present in every session. To check, Roberto runs `/plugin` and searches the **Built-in** tab for `cc-plugin-plan`, or the **Installed** tab before v2.1.333. A teammate who prefers plan mode to the sidebar can disable the mod in `/plugin` and use plan mode instead.